Priya looks after systems at a bookkeeping firm. For some clients she wants an AI agent only to look through the ledger, and for others she wants it to make entries. She needs to know whether that choice has to be the same for everyone.

With Meridian Connector for Xero, the Claude marketplace plugin that delegates client accounting work to Meridian Starter, the choice is made client by client. Its listing lays out the sequence. The firm connects the clients it authorizes, then chooses read-only or read-write ledger access for each client, and works from the AI tool its team uses; the listing names Claude and Cowork. Afterward the team reviews the results and any items that need its judgment. Priya could therefore set read-only access for the first group of clients and read-write access for the second, and leave unauthorized clients unconnected.